An agent built on Claude can reason after one tool call and before the next, and it can hold on to that reasoning when a new turn begins. The Claude Platform feature behind both behaviors is thinking, in which Claude works through a problem ahead of answering. The application plays a part: returning the thinking blocks from Claude's responses is required within a tool loop. Outside the loop it is advised, since models that retain earlier blocks draw on them.